**Why a short follow-up to Claude on Bedrock gets a confusing reply**

*Q: I'm new to all this! I asked Claude through Amazon Bedrock "What's 1+1?" and it answered fine. Then I made a new call with just "And 3 more?" and the reply made no sense. Did I break something?*

Nothing is broken. In that second call, Claude received only the words "And 3 more?" as an isolated message. It had no knowledge of the "What's 1+1?" exchange, because Amazon Bedrock and Claude don't store messages and each call is independent. Claude still does its best to respond, but with no idea what "3 more" is being added to, its answer won't make sense. Resend the earlier question and answer together with the follow-up, and Claude has the context it needs.